If a local MCP server stops in Claude Code and the organization is managed in Anthropic's Enterprise Admin Console, an organization setting may be the reason. From version 2.1.335, released December 3, 2026, Claude Code began stopping local servers that no admin's allowlist names whenever the organization has turned off "Allow local MCP servers".